**If I pick up my Claude Code session from my phone with Remote Control, my project gets moved to the cloud and runs there, right?**

No, that describes a different feature. Remote Control lets you carry on a local Claude Code session from a phone or a browser through claude.ai, and the only remote part is the interface. Your files remain on your machine, and code keeps executing there too. A cloud session is the one that runs in a cloud sandbox. Choose Remote Control when the session already lives on your own computer and you want to continue it from another screen.